**Hiding Claude Code worktree files from the main checkout**

After you start Claude Code sessions in git worktrees (separate working directories with their own files and branches), their contents can appear as untracked files in the main checkout. By default Claude Code places worktrees in a folder under the repository root. One ignore entry prevents the clutter: open `.gitignore` and add this line.

```
.claude/worktrees/
```